Within fifteen minutes, engineers in one pilot had a commerce agent working and accepting prompts. The company running the pilot took that as a sign of the potential in pairing Anthropic's AI capabilities with its own commerce platform and its commerce expertise for small and medium-sized businesses (SMB). That company was Wix, which described the result in a testimonial for Anthropic's article on building commerce agents with Claude.